**Who actually puts the memory files into a self-hosted sandbox?**

*I assumed Anthropic pushes a memory store's contents into my sandbox once I attach it. Is that right for self-hosted Claude Managed Agents?*

That assumption doesn't hold for self-hosted environments. There, the job belongs to your worker, the process you run that claims work items and handles their sessions. Your worker downloads every attached memory store into the sandbox, and it also syncs whatever the agent changed back to the store. Anthropic's infrastructure does not materialize the store for you in this setup. This is the difference between self-hosted and cloud environments for memory in the Claude Managed Agents beta, and it is why the worker and its host have requirements of their own.